`"Agent"` and `"Task"` are two names for the same subagent tool in the Claude Agent SDK. `tool_use` blocks call it `"Agent"`, while the `system:init` tools list calls it `"Task"`. Before Claude Code v2.1.63, `tool_use` blocks used `"Task"` too. Detection code keeps working across SDK versions when it matches both values in `block.name`, as in this TypeScript condition:

```typescript
block.type === "tool_use" && (block.name === "Task" || block.name === "Agent")
```